Owen is the organization owner for Claude at a youth sports charity. The development team keeps asking him to make their Raiser's Edge NXT donor data reachable from Claude for everyone, and he is not sure where to click. What he needs is the Blackbaud connector, which gives Claude secure access to that fundraising data. As organization owner, he opens the connectors directory, searches for Blackbaud and opens its page. There he selects "Connect for your team" or "Add for your team", then follows any prompts to finish. His steps are one part of the setup. A Blackbaud marketplace admin has separate steps in the Blackbaud Marketplace, and individual users connect with their own Blackbaud ID and grant permissions.